**Where's the web search switch? I always used to flip it on before asking Claude about current stuff, and now I can't find it anywhere.**

You can stop looking. In unified Claude, the experience in which chat and Cowork share one conversation, there is no web search toggle to turn on. Claude searches the web when it helps, so just ask your question.

Organizations have one control over this. On Team and Enterprise plans, an Owner can turn web search off for the organization. If you're on one of those plans and Claude never seems to search, ask an Owner whether web search has been turned off.